An MCP App widget in Claude learns its election key, the server-issued value used to decide which copy is newest, only after it connects to the host. Soon after `connect()` resolves, the host hands over the tool result that mounted this particular widget. When that result contains the key, the widget announces it to its siblings on a `BroadcastChannel`; without a key, it broadcasts nothing. The channel is opened in TypeScript as follows:

```ts
const channel = new BroadcastChannel("my-app-cart-supersede");
```

The result itself arrives through the `toolresult` event of the `@modelcontextprotocol/ext-apps` SDK.